Connection tests and circuit breaker recovery checks in Claude Enterprise's Inference hooks need a time limit whether or not prompts are currently going to the AI security server. Both the **Test connection** control and those recovery checks take that limit from **Prompt verdict timeout (ms)**, which is why you can still edit that setting with **Check prompts and tool calls** off. Adjusting it is not the way to give files more time: the beta file checks follow their own, independent timeout.